**Planning memo: open items before a reseller turns on user profile IDs**

*Context.* We sell Claude API access to other companies. Each company gets a user profile with `access_type` set to `passthrough`, and its `uprof_` ID goes in the `anthropic-user-profile-id` header so that Anthropic can tell customers apart. Traffic leaves through a gateway calling `claude-opus-5-6`, a Microsoft Foundry deployment hosted on Anthropic, and Claude Code workers.

*Item 1: Foundry organization link.* The organization that holds our Foundry resource has to be linked to the one that created the profiles. Without the link, the ID check can fail and requests return a `400` error of type `invalid_request_error`. Confirm the link before enabling this route.

*Item 2: Claude Code workers.* The ID is added as a custom header, which applies to an entire process, so the shared worker must be split into one process for each customer. Workers authenticate with a credential from the profile-creating organization instead of a claude.ai login. The Claude Agent SDK follows the same rules. Should either move to Amazon Bedrock, we contact our account team instead.

*Item 3: One ID per conversation.* The gateway must stamp the same `passthrough` ID on every request in a conversation. A change to or from another ID, or an omitted ID, can make the API drop earlier thinking blocks just as it drops blocks from another account, leaving `claude-opus-5-6` to answer without that reasoning.

*Item 4: Launch-day effects.* Turning the ID on is itself such a change for conversations already underway. Support should expect lost thinking blocks, token counts that exclude them, and `404` errors on requests that continue a message thread. We send the ID regardless.